A robotics firm calls the Claude API from CI jobs and from servers in its own building. None of these has a cloud provider identity, so the team assumes static keys are the only choice.

Workload Identity Federation, which exchanges a signed JWT for a short-lived Anthropic access token, also supports these identity providers:

- **GitHub Actions:** CI workflows using the Actions OIDC token.
- **Kubernetes:** self-managed and on-premise clusters using projected service-account tokens.
- **Okta:** service applications using the client-credentials flow.
- **SPIFFE:** workloads with JWT-SVIDs from SPIRE or another conformant issuer.
- **Idira Secure Workload Access:** workloads with SPIFFE JWT-SVIDs that it issues.

In the Claude Console, an organization admin starts the **Connect workload** wizard at `platform.claude.com/keys/workload-identity`. GitHub Actions and Kubernetes have their own tiles. Other standards-compliant providers, such as SPIFFE or Okta, use **Custom OIDC**.